**Q: New here. What has to be in place before `/wrap-up` from anthropics/launch-your-agent will work? Is an API key required?**

One thing is required: a `./my-agent/` folder, which `/launch-your-agent` creates while building your Claude Managed Agent. If that folder is missing, the `wrap-up` skill tells Claude to say so, stop, and point you at `/launch-your-agent`.

The key is optional. An `ANTHROPIC_API_KEY` in `my-agent/.env` lets the skill fetch live status from the API. Without it the wrap-up still runs, but it is describe-only and cannot show live status, and the skill has Claude say in one sentence that live status needs the key in `.env`.